A finance chief at an appliance maker hears that the company's toaster may copy the patented look of a rival's control dial. She wants a dollar figure for the exposure. The infringement-triage skill in the ip-legal plugin of anthropics/claude-for-legal will raise the issue but will not supply the number. Design patent damages under 35 U.S.C. §289 are the infringer's total profits on the "article of manufacture," which can be the whole product or a component. The skill cites *Samsung Electronics Co. v. Apple Inc.*, 580 U.S. 53 (2016). In her case the article might be the toaster or only a part of it. This analysis is separate from the reasonable-royalty or lost-profits analysis used for utility patents. The skill tells Claude to flag §289 damages and not to compute them, because that is specialist work.